Changing which GitHub repositories, plugins, outside-service credentials, or allowed and blocked domains belong to a Claude Tag Bundle can be done programmatically, and so can changing its instructions for Claude. The same goes for attaching this named set of access to a Slack channel or workspace, or detaching it. The interface for all of these operations is the Claude Tag API, a beta offered to Claude Enterprise organizations only.